A ranked table of Claude Enterprise members with ID, email address and spend can be built from one cost query. The default order already puts the biggest spender on top, with one row per person. Read the ID from `group.actor.user_id` and the address from `group.actor.email_address`. Interpret `cost.amount` together with `cost.currency`, because the amount is in that currency's minor units. The query is the Usage and Cost Analytics API cost endpoint, exposed in Python as `client.beta.organization.analytics.cost.list`.

```python
import anthropic

client = anthropic.Anthropic()

cost_rows = client.beta.organization.analytics.cost.list(
    starting_at="2026-06-01T00:00:00Z",
    actor_types=["user_actor"],
    group_by=["actor"],
    limit=1000,
)

for cost_row in cost_rows:
    actor = cost_row.group.actor
    if actor is not None and actor.type == "user_actor":
        print(actor.user_id, actor.email_address, cost_row.cost.amount, cost_row.cost.currency)
```